The surf-forecast app's briefing assistant has always run inference in one pinned geography. A developer wants to try a single run in a different one while everyone else keeps the usual setup.

Claude Managed Agents allows this per session. When the session is created with an `agent_with_overrides` object, an `inference_geo` placed inside the `model` override takes effect for that session. The value is checked at session create against the workspace's `allowed_inference_geos`, so the trial geography has to be one that the workspace permits.

There is a trap for any later override that changes only the model. A `model` override replaces the agent's `model` object completely, so leaving `inference_geo` out does not preserve the agent's pin. That session follows the workspace's default inference geo. To stay on the pinned geography while overriding the model, the developer writes the same `inference_geo` value into the override.